Experts who want to read what an agent did and say what went wrong need every transcript kept, together with a record of the versions that produced it. This holds whether the review happens during evaluations or while the agent is in production. The component that provides it is the observability platform, one of the pieces of the production-ready stack that Anthropic describes in "Don't let infrastructure slow down your agent build."